**Q: First request to the assistant-ui Managed Agents quickstart fails. Sometimes `No agent ID`, sometimes a 404. Same problem?**

They usually have different causes. `No agent ID` likely means `ant apply agents environments` hasn't run in this directory, so there is no `claude-lock.json` beside `package.json`. That lock file holds the agent and environment IDs the app reads. The command may also have stopped partway, in which case you run it again and read its output.

A 404 on the first call likely means either that the organization has no Managed Agents access or that the agent recorded in `claude-lock.json` was archived. For an archived agent, `ant apply` will say so, and `--force` creates a replacement.